Restaurants send their menus to a delivery platform as photos or as PDFs, and an editor screen outlines every price. For photos, the developer converts Claude's pixel coordinates after the response and the outlines fit. With PDFs, there is no width or height to feed the conversion.

Rescaling afterward cannot cover PDF uploads to the Claude API. It works by computing the size Claude resized an image to, and that calculation starts from the pixel width and height of the uploaded image. PDF pages are rasterized (turned into images) server-side at dimensions you don't control, so returned coordinates can't be reliably mapped onto the page.

Rasterize each menu page to an image yourself instead. Resize it to fit the limits of your model's resolution tier, send that image, ask for pixel coordinates, and draw the outlines directly on the image you sent.